**Since the mcpdo daemon is protected by a token, I figure any MCP server I connect through it is sandboxed. Right?**

No. The token controls who can command the `mcpdod` daemon, and it places no limit on what a server can do. A stdio MCP server, one launched locally by a command such as `node build/index.js`, runs with your full user privileges when connected through the experimental `mcpdo` client. If you don't fully trust such a server, make its stdio command a container, for example a `docker run` invocation. HTTP and SSE servers are a different case: they run no local code, so they need no process isolation.